**Irreversible, but not always complete: removing claude.ai content by API**

Two cautions apply before a Claude Enterprise organization removes content through the Compliance API: a successful delete can't be recovered, and related content may survive it. With that in mind, match the target to the call. A whole project goes through Delete project, and a single text document in a project goes through Delete project document by its ID. A file, whether in a chat or a project, goes through Delete file. A conversation goes through Delete chat.